To build a lesson page in the `k12-lesson-plan-creation` skill from anthropics/k12-teacher-skills, Claude draws on a set of blocks. Text and headings use `paragraph`, `labeled`, `h2`/`h3`, `phase_header` and `list`. Parallel items and data use `cards` and `table`/`data_table`, and writing space uses `fill_table` and `answer_box`. There are also `number_line` and `source_card`, the arranging blocks `group`, `columns` and `page_break`, and `from_shared` for registered content. A `callout` is marked `special`, `student-task`, `teacher-note` or `student-note`. These are the block types of the `lesson.json` schema.